Six months after a freight logistics firm rolled out Claude Enterprise, a developer on its data team is asked to feed a reporting warehouse. Managers want to see who is active, which projects, skills and connectors get used, and what it all costs. So far he has copied figures by hand from the Analytics dashboard in claude.ai.

He can pull this data programmatically with the Claude Enterprise Analytics API. Its endpoints give Claude Enterprise organizations engagement, adoption and cost data across chat, projects, Claude Code and more.

Access needs an Analytics API key: an Enterprise Admin API key with the `read:analytics` scope. The primary owner creates it in claude.ai under **Organization settings**, then **API**. A Console Admin API key (`sk-ant-admin01-...`) cannot call this API. Each request sends the `anthropic-version` header, and the default rate limit is 60 requests per minute for the whole organization.